**The biggest shortcut has the biggest price**

Dispatchers at a plumbing company wait several seconds while Claude turns a caller's description into a job ticket with parts and priority. Their developer asks which single change could take the reasoning step out of that wait.

On the Claude API, turning thinking off does that, on the models and effort levels that accept the setting. The thinking tokens (the model's reasoning apart from its reply) disappear, so the task usually finishes sooner. Among the latency levers, though, this is the steepest trade of capability for seconds, and it can cost a large share of quality.

The developer should run the ticket eval, a set of test cases with known good answers, with thinking on and off, then compare seconds and correctness together. Tickets that arrive faster with the wrong parts listed would show up there before dispatchers see them.